Why did an agent pick a particular next call after a lookup came back? The reasoning may be at the top of the following Messages API response, since Claude Opus 5.6 can open with thinking about a returned tool result. To read this interleaved thinking, inspect the thinking blocks in every response of the loop, and set `display` to `"summarized"` in the request. The Python SDK form is:

```python
thinking={"type": "adaptive", "display": "summarized"}
```